**Q: We're upgrading our app from Claude Opus 5.5 to Claude Opus 5.6. I assume we need to rewrite all our prompts for the new model?**

No. Keep the prompts you already run on Claude Opus 5.5 when you switch to Claude Opus 5.6 (`claude-opus-5-6`). Anthropic's Opus 5.6 prompting guide describes specific behaviors, such as reading more than a research task needs or calling tools before stating a plan. Edit a prompt only where you see one of those behaviors in your own application, and leave the rest alone.

The starting point differs if your prompts were written for a model older than Opus 5.5. In that case, read the Prompting Claude Opus 5.5 guide first, then turn to the Opus 5.6 patterns.